Marisol, a political reporter, is preparing a story on the stock dealings of American legislators. She also wants to check prices and upcoming earnings dates for the companies involved. A colleague mentions the ORTEX plugin for Claude, but she has heard of it only as a tool for short interest, which is data on how heavily a stock is shorted.

The plugin covers more than that. Beyond short interest, its Claude marketplace listing names options data, stock scores and peers, fundamentals, prices, earnings and macro calendars, US Congress trades and ETF data.

Three of those items line up with Marisol's story. US Congress trades address the legislators' dealings, prices address the stocks themselves, and the earnings calendar addresses the reporting dates. Short interest remains the plugin's lead data, and these other categories come with it in the same plugin.